Claude Opus 4.8 is the most capable model in the Opus 4 series, and its Claude API surface is the same as Claude Opus 4.7's: adaptive thinking only, with sampling parameters and `budget_tokens` removed. Upgrading from 4.7 to 4.8 means swapping the model ID to `claude-opus-4-8` and re-tuning prompts, since no new breaking changes apply. Each model has a 1M context window, and on Claude Opus 4.8 it is billed at standard API pricing with no long-context premium.